**Questions for a security team evaluating Claude Security**

Claude Security is Anthropic's code-scanning product for security teams. The questions below set out what the product does and what Anthropic has said about its use.

*How does it examine code?* Claude Security approaches a codebase as a security researcher would when scanning it.

*What reaches the team after a scan?* The team receives validated findings. A finding is an issue reported by a scan, and Claude Security validates each one before the security team sees it.

*Does it stop at reporting a problem?* It goes further and generates a targeted patch. Someone on the team can open that patch in Claude Code and work through it there.

*Must existing workflows be replaced?* According to Anthropic, teams are adding Claude Security to their current application security (AppSec) review, triage, and detection workflows, and they are doing so without ripping anything out.

*Have other teams used it?* Anthropic ran a preview of Claude Security in which hundreds of teams took part. The company says it drew lessons from those teams in three areas: the quality of detection, how to get from a finding to a fix faster, and how to turn scans into ongoing coverage.